# Five cost beliefs checked against Anthropic's measurements

**"A cheap executor with a strong advisor always saves money."** An advisor is a second model that the working model, the executor, consults. On the Chartography chart-reading benchmark on Claude Managed Agents (August 30, 2026), low-effort Claude Opus 5 advised by Claude Fable 5.1 scored 65.0. Fable 5.1 alone at `medium` scored 67.5, a tie within noise, and the pairing cost about 1.8 times more per task in ratio terms. Consulting on most tasks costs more than running the stronger model directly.

**"A configured advisor gets used."** Claude Opus 5.5 at `low` called its Fable 5.1 advisor once in 300 Chartography tasks on September 20, 2026, with server-side fallback off and a safety classifier judging each tool call. It scored 59, 63 and 63 with the advisor and 70, 68 and 68 without.

**"The cheapest run is the weakest."** Among solo Chartography runs at `low`, Opus 5.5 scored 68.7 at about $0.03 USD a chart. Fable 5.1 scored 62.5 at $0.15 USD, and Opus 5 scored 49 at $0.16 USD.

**"That price holds for any traffic."** It assumes that another session of the same agent ran within the previous 5 minutes, so the shared system prompt and tools arrive as a cache read. Run by itself, a chart costs roughly $0.03 USD more on Opus 5 or Opus 5.5 and $0.12 USD more on Fable 5.1. Sandbox time, under 1% in the August 2026 runs, is not included.

**"A tight output cap always lowers accuracy."** Fable 5.1 at default effort solved 94 of 100 SWE-bench Pro problems at both 16,384 and 64,000 tokens (one run each, August 26, 2026). That stratified subset's scores are not comparable with its 482-problem parent set's.